About 36% of pull requests, the proposed code changes that engineers submit, begin as a prompt at one company, and Claude Code then carries out the work inside an isolated dev box (a development environment kept separate). The company is Stripe. This share is reported in the claude.com series Office Hours with Boris Cherny, in the episode whose guest is Stripe's Chief Executive Officer, Patrick Collison.